**Tracing a deletion in an EFS bucket with CloudTrail**

An object has vanished from an Amazon S3 bucket that you hold for Enterprise Frontier Safeguards (EFS) on Claude Platform, and you want to know why. The record comes from CloudTrail data events, which you turn on for the bucket yourself. Every event names the IAM role and its source identity, the label Anthropic gives to a session's job.

Match the event to what each role is allowed to do:

- **A transcript version was deleted.** Look for the transcripts role with `anthropic-efs-transcripts-removal`. This role writes, lists and permanently deletes under `transcripts/`, and cannot read what is there.
- **A version under `media/` was deleted.** Media-erasure lists that folder and permanently deletes versions in it, and has no other job.
- **An object under `slab/`, `media/` or `slab-manifest/` was soft-deleted.** Maintenance does this. It also reads and writes there and reads reports under `inventory/`, but it never removes a version.
- **A test object under `verify/` came and went.** The verify role writes, reads and deletes these.
- **Ingest or read appears.** Ingest writes under `slab/` and `media/`, while read reads and lists the three retained-data folders.

All seven roles exist in every setup, used or not, so finding a role with no activity is normal.

An expired file leaves no data event, because lifecycle expiry is not recorded there.

If your own audit role is refused by the bucket, check its name. The bucket policy rejects roles whose names begin with `anthropic-efs-`, apart from pathless roles in the same account that continue with the bucket's 20-character digest and a hyphen. Keep that prefix out of the name and path of any role of yours.